# How to retrieve a Managed Agents memory store on Amazon Bedrock with curl

This procedure fetches one memory store through the beta Managed Agents API on Amazon Bedrock.

**1. Set the environment variables.** The command reads five of them: `AWS_REGION`, `MEMORY_STORE_ID`, `AWS_ACCESS_KEY_ID`, `AWS_SECRET_ACCESS_KEY` and `AWS_SESSION_TOKEN`.

**2. Build the URL.** The host is regional and has the form `https://bedrock.$AWS_REGION.amazonaws.com`. Append the path `/anthropic/v1/memory_stores/$MEMORY_STORE_ID` to it.

**3. Add the Anthropic headers.** Anthropic's example request sends `anthropic-version: 2026-10-21` and `anthropic-beta: managed-agents-2026-04-01`.

**4. Sign the request.** The example authenticates with AWS SigV4 signing, which takes three pieces in curl. The option `--aws-sigv4 "aws:amz:$AWS_REGION:bedrock"` turns on signing, `--user` carries the access key ID and the secret access key joined by a colon, and the `x-amz-security-token` header carries the session token.

**5. Run the command.**

```bash
curl https://bedrock.$AWS_REGION.amazonaws.com/anthropic/v1/memory_stores/$MEMORY_STORE_ID \
    -H 'anthropic-version: 2026-10-21' \
    -H 'anthropic-beta: managed-agents-2026-04-01' \
    --aws-sigv4 "aws:amz:$AWS_REGION:bedrock" \
    --user "$AWS_ACCESS_KEY_ID:$AWS_SECRET_ACCESS_KEY" \
    -H "x-amz-security-token: $AWS_SESSION_TOKEN"
```

The variable `$AWS_REGION` appears twice, once in the host name and once in the signing string, so a single setting keeps both in agreement. The two Anthropic headers are in single quotes because they hold fixed text. The signing string, the credentials and the token header are in double quotes so that the shell expands the variables inside them.